On a whiteboard at a freight shipping startup, 26 ticket types are circled into three clusters: tracking, claims and accounts. The developer wants the Claude API to sort tickets the same way, broad first and narrow second.

That design is a hierarchical classifier, built in two steps. First, organize the intents (request types) in a taxonomic tree structure. Second, create a series of classifiers at every level of the tree so that routing cascades downward. In Python, each classifier can be one call with its own prompt:

```python
import anthropic

client = anthropic.Anthropic()

def classify(prompt):
    return client.messages.create(
        model="claude-haiku-5-5",
        max_tokens=2048,
        output_config={"effort": "low"},
        messages=[{"role": "user", "content": prompt}],
    )
```

The top-level answer decides which branch's prompt runs next. Several classifiers can increase latency, which is why Anthropic recommends Haiku, the fastest model.